**Replacing `pip install` or `uvx` in a Claude directory plugin**

A hook, skill line, or script that installs or runs a Python package triggers **Installs code in a way the directory can’t check** in the Claude plugin directory's scan, for an organization with Verified status. The plugin needs a committed `uv.lock` and `pyproject.toml`, produced in the root of the plugin folder by `uv init --bare` followed by `uv add <package>==1.2.3`. Your own script then starts through `uv run` with these options, where `${CLAUDE_PLUGIN_ROOT}` is the plugin's installation directory and `server.py` stands for your script:

```bash
uv run --directory ${CLAUDE_PLUGIN_ROOT} --project ${CLAUDE_PLUGIN_ROOT} --frozen --isolated --no-dev --no-build --no-config --no-python-downloads ${CLAUDE_PLUGIN_ROOT}/server.py
```